Printing "0 parts" for a location that nobody looked at would state something false. That is a risk in a nonconformance report (NCR) whose structured record stores an unchecked location as `qty: 0` with `checked: false`. The containment table that people read therefore takes its quantity cell from `checked` instead of `qty`. Unchecked rows show "not checked" and omit the number, while rows that were checked and had none on hand show "0 (checked)". Claude is given this rule by the `ncr-writeup` skill in Anthropic's Claude for Manufacturing plugin.